The Unreal lifecycle workflow guidance in the Zoom plugin, part of Anthropic's knowledge-work-plugins repository, covers the later stages of a Zoom Meeting SDK integration in Unreal as well as its setup. Once the join/start flow has run, in-meeting events are handled through the event interfaces of the wrapper. The sequence then closes with cleanup, in which the session and its resources are released.